**I want a full day of per-minute data from `usage_report/messages` but got just an hour's worth. Can I get all of it in one go?**

Yes, by raising `limit`. In Anthropic's legacy Admin API reports, `GET /v1/organizations/usage_report/messages` and `GET /v1/organizations/cost_report`, `limit` counts time buckets rather than rows:

| Bucket width | Default | Maximum |
| --- | --- | --- |
| `1d` | 7 | 31 |
| `1h` | 24 | 168 |
| `1m` | 60 | 1,440 |

You received the default of 60 one-minute buckets, and `limit=1440` covers a day. `cost_report` is daily only. For anything longer than a page, follow `next_page` while `has_more` is true. Paging can go faster, but repeated polling of these reports should stay at about once a minute.